**Legal asked for the Compliance API, security asked for Inference hooks. Aren't those two names for the same Claude Enterprise feature?**

They are separate features with a shared audience: security, legal, and compliance teams at Claude Enterprise organizations. Three things set them apart.

- **Timing.** Inference hooks act inline, before inference runs. The Compliance API acts after the fact.
- **Function.** Inference hooks allow or deny each governed request and covered file in real time. The Compliance API retrieves activity, chats, files, projects, session transcripts, and users for audit and export.
- **Caller.** For Inference hooks, Anthropic calls your AI security server, an HTTPS service that your organization or its security vendor operates. For the Compliance API, you call Anthropic's API.